A security engineer evaluating sandbox designs asks: if one tool checks a policy and another enforces it, how do we know they read it the same way?

The openshell-policy reference in Anthropic's claude-quickstarts repository rests on that agreement. OpenShell's prover decides whether a sandbox's policy stays inside its signed ceiling, and OpenShell's enforcer applies the policy to real traffic. ARCHITECTURE.md reports that one case where the two did not agree was found by hand.

Each side has its own check today. `test_real_prover.py` pins the prover's answers, and this target samples the enforcer's:

```
make enforce-check
```

The document proposes something stronger: a table of rule shapes run through both, with the enforcer's Rego evaluated at the pinned version, as OpenShell's own `runtime_parity` test does. That would make agreement a gate for every upgrade. It remains an open point.